**Reaching Claude through Foundry from existing Python code**

Priya maintains a Python script that drafts product descriptions for an online furniture shop. It was written with the `Anthropic` class from the Anthropic Python SDK. Her company has now set up a Foundry resource, and she is asked to send the script's requests there. She wonders whether she needs to write her own HTTP wrapper.

No wrapper is needed, because the Anthropic Python SDK has a client class for this case. To use the library with Foundry, Priya replaces the `Anthropic` class with `AnthropicFoundry` and gives it her API key and the name of her Foundry resource:

```python
from anthropic import AnthropicFoundry

client = AnthropicFoundry(
    api_key="...",
    resource="my-resource",
)
```

She then sends requests through that client with `client.messages.create`, passing `model`, `max_tokens` and `messages`.